**Q: What does Claude Code actually do, in order, when it runs one Binder Gauntlet GPU step on Kubernetes?**

It works from `gpu-job.example.yaml`, the example manifest that gives the shape of one step in Route B, the cluster option of Anthropic's Binder Gauntlet plugin for de novo miniprotein binder design. For each step the Claude Code session copies that file and fills in the name, command and resources. It applies the manifest, then waits for the Job, either with `kubectl wait` or by polling `kubectl get job`. Afterwards it saves the `kubectl logs` output under `jobs/` in your working folder and reads the result.